Before building a cost breakdown for Claude spend, ask one question: is this a Claude Console organization or a Claude Enterprise organization? In the Console case, the unit of breakdown is the workspace and the tool is the Usage and Cost Analytics API. In the Enterprise case, you attach your own codes, such as `CC-4410`, to claude.ai projects and reports group usage and cost by them. That Enterprise mechanism is the project tags beta.